**A prompt that generates an artifact, which is then graded**

Picture a Claude-powered app whose prompt produces an artifact that varies from build to build, with the eval scoring the artifact. A comparison run that only re-scores the existing artifact skips that variation, so the build has to be run again. Doing so shows, for free, how often results flip in an unchanged environment, and the threshold for keeping an edit belongs outside that noise. This comparison run is the no-change control.